**The `check` field of a failed storage check**

`check` names the verification check that a customer-owned Cloud Storage bucket failed for Claude on Google Cloud's Agent Platform. It appears in each `failed_checks` entry returned by the Claude API's beta Get Google-Managed Project Data Controls endpoint. The values are `bucket_settings`, `deletion_policy`, `encryption`, `grant_mismatch`, `kms_key_refused`, `label_mismatch`, `lifecycle_rules`, `location_mismatch`, `probe_failed`, `project_not_verified` and `versioning`. Anthropic may add values.